**Decision guide: form mode or URL mode for MCP elicitation**

A Model Context Protocol (MCP) server that needs something from the user can ask through elicitation. SEP-1036 (created 2025-07-22, Final) defines two modes. Form mode is in-band: the server asks for structured data, optionally validated against a JSON schema. URL mode is out-of-band: the user is sent to an external URL, and the interaction does not pass through the MCP client. The choices below follow that proposal, which is a historical record; the current MCP specification and its changelog govern wherever the protocol has since changed.

**Is the information non-sensitive, such as a GitHub username?** Choose form mode. Elicitation in the 2025-06-18 specification was built for this kind of structured in-band request, most often pictured as a form that the client renders.

**Is it an API key, a password or another credential?** Choose URL mode. Credentials must never transit intermediary systems, and SEP-1036 names collecting API keys through form-style elicitation as an insecure practice.

**Does the server need to call a third-party API on the user's behalf?** Choose URL mode to run the external OAuth flow. The MCP authorization specification handles only the client's authorization to the server and does not cover the server's authorization to a third party. Token passthrough is no alternative, because the MCP Security Best Practices explicitly forbid it.

**Is the user paying or subscribing?** Choose URL mode. Financial transactions require PCI compliance and secure payment processing, which in-band data collection cannot achieve.

One test covers all four questions: if the interaction must not pass through the MCP client, it belongs in URL mode.